**Annotated rewrite: the same weather request on Claude Opus 5 and Claude Opus 5.6 (Python SDK)**

On Claude Opus 5, this call forces the model to use one named tool:

```python
client.messages.create(
    model="claude-opus-5",
    max_tokens=1024,
    tools=tools,
    tool_choice={"type": "tool", "name": "get_weather"},
    messages=[{"role": "user", "content": "What is the weather in Paris?"}],
)
```

Swapping in the new model ID alone yields a 400 error:

```text
tool_choice: type "tool" and "any" are not supported for this model.
```

Claude Opus 5.6 has no forced tool use, and the token counting endpoint refuses those two types as well. Code written for Claude Opus 5, 4.8, 4.7, 4.6, 4.5, 4.1, or Claude Sonnet 5 is affected. The working version follows:

```python
client.messages.create(
    model="claude-opus-5-6",
    max_tokens=1024,
    tools=[{**tool, "strict": True} for tool in tools],
    tool_choice={"type": "auto"},
    messages=[
        {
            "role": "user",
            "content": "What is the weather in Paris? Use the get_weather tool.",
        }
    ],
)
```

**`tool_choice`.** The type becomes `auto`, paired with strict tool use here. Structured outputs are the other option.

**`messages`.** The tool's name moves from the parameter into the prompt, which now tells the model when the tool applies.

**`tools`.** The list comprehension turns on strict tool use for every tool, which is broader than real code should be. Limit `strict: true` to custom tools with an `input_schema` inside the JSON Schema limitations. One such limitation is that each object sets `additionalProperties: false`. Remove any nonstandard schema keywords too.

**After the call.** Claude Opus 5.6 might not use the tool, so look for a `tool_use` block and handle its absence. Strict tools also require handling for output that fails the schema.